The bucket connected in step 3 of setting up to offer Enterprise Frontier Safeguards (EFS) on Claude Platform should be able to receive Transcripts and Safety Cases. Transcripts are readable copies of prompts and responses. A company lacking a bucket with that ability gets no Safety Cases for requests that carry a user profile ID.